Anthropic Sandbox Runtime (srt) applies its Linux seccomp filter, which blocks Unix domain socket creation, in two stages. In the first, the outer bwrap (bubblewrap, the Linux sandboxing primitive that srt uses) creates the sandbox with filesystem, network and PID namespace restrictions. The socat processes that bridge the network then start inside this sandbox. They need Unix sockets, and the wrapper waits until both of them are listening. The filter itself is applied later, in the second stage, by the `apply-seccomp` binary.